# What a Claude Code Plugin Agent Is

Anthropic's GitHub repository anthropics/claude-plugins-official contains plugin-dev, a toolkit for building Claude Code plugins. One of the toolkit's skills, agent-development (version 0.1.0), covers agent structure, system prompts, triggering conditions and development best practices. The skill is written to activate when a user asks, for example, to "create an agent" or "write a subagent", or brings up "agent frontmatter", "agent tools" or "agent colors".

The skill defines agents as autonomous subprocesses that handle complex, multi-step tasks independently. It separates them from commands by purpose: agents are for autonomous work, and commands are for actions that the user initiates.

An agent is stored as a Markdown file that begins with YAML frontmatter, a block of settings between two `---` lines. Four frontmatter fields are required: `name`, `description`, `model` and `color`. A fifth field, `tools`, is optional. The Markdown body below the frontmatter becomes the agent's system prompt, the text that defines how the agent behaves.

```markdown
---
name: agent-identifier
description: Use this agent when [triggering conditions]...
model: inherit
color: blue
tools: ["Read", "Write", "Grep"]
---

You are [agent role description]...
```

Among the five fields, the skill singles out `description` as the most critical. That field defines when Claude should trigger the agent. It is loaded into context whenever the agent is registered, and this lets the harness decide when to dispatch the agent.